**ARCHITECTURE.mmd**

`analysis/$system/ARCHITECTURE.mmd` is a second file that the code-modernization plugin's modernize-assess command writes next to `ASSESSMENT.md`, with `$system` standing for the name of the assessed legacy system. It holds the domain diagram produced by the legacy-analyst subagent, a Mermaid graph of the system's major functional domains and how they depend on each other. The Architecture at a Glance part of the assessment refers to this diagram.